A newly hired engineer starts her first rotation and opens last week's handoff, worried it will be a wall of acronyms and dashboard names. Reports built from the handoff report template of the `oncall-handoff` skill, part of the claude-tag-oncall plugin in anthropics/claude-tag-plugins, are meant to be readable by someone in her position. Every section follows the skill's "How to write it — simple, for a reader with no context" section. That means plain short sentences, users described before metrics, metrics glossed, acronyms expanded, and diagrams and charts sent as their own messages with captions. The template also carries a list of writing rules, which act as format checks layered on top of that style. A team may replace the template when its playbook, runbook, imported custom-instructions doc, oncall memory, or a person in the channel defines a different one.